After Cohere reorders a set of candidate strings, an application still needs the chunk metadata behind each winner. The Python code in the Claude Cookbook guide "Enhancing RAG with contextual retrieval" (September 13, 2024) recovers it by position. Since the strings sent for reranking were built in the same order as the search hits in `semantic_results`, indexing that list with `r.index` finds the matching chunk. The reranker's own rating, `r.relevance_score`, is kept alongside it for each entry of `rerank_response.results`.

```python
for r in rerank_response.results:
    original_result = semantic_results[r.index]
    retrieved_docs.append(
        {"chunk": original_result["metadata"], "score": r.relevance_score}
    )
```